A platform engineer reads the repositories Claude can reach, edits the result and prepares to send it back. He knows the read hides some access and worries that his update will erase what he cannot see.

In Claude Tag, a Bundle grants Claude access to GitHub repositories, and the Claude API's beta Update Bundle Repositories endpoint replaces them:

```
POST /v1/organizations/claude_tag/bundles/{bundle_id}/repositories
```

Access that a read does not return is left as it is. A read omits access to a personal account's repositories and access that Claude's GitHub App cannot use now.

There is one exception. Adding `owner/*` removes access to a repository that Claude's GitHub App no longer reaches in that GitHub organization. If the engineer adds such an entry, that unreachable repository's access goes away even though his read never showed it.